# Code review: Agent tool handling in a TypeScript Agent SDK app

The pull request adds a check for whether delegation is available, plus a typed fixture for the built-in `Agent` tool, which starts a new agent that handles complex, multi-step work on its own.

```typescript
import type { AgentInput } from "@anthropic-ai/claude-agent-sdk/sdk-tools";

// tools comes from the SDKSystemMessage init message
const canDelegate = tools.includes("Agent");

const fixture: AgentInput = {
  description: "Audit flaky tests",
  prompt: "Find the tests that fail intermittently and explain why.",
  team_name: "qa",
  mode: "plan",
};
```

**Comment 1: look for `Task`.** The init message's `tools` array reports this tool under its earlier name, `Task`, to stay backward compatible. Check for that string. `Task` also continues to work as an alias for `Agent` when the session has the tool available.

**Comment 2: drop `team_name`.** It is deprecated, and it is ignored.

**Comment 3: `mode: "plan"` does not do what the fixture implies.** On Claude Code v2.1.212 or later, `mode` is deprecated and has no effect. The subagent takes either the parent session's permission mode or the `permissionMode` from its own definition, and the subagent inheritance rules choose between them.

**Comment 4: cover the fields that matter.** Only `description` and `prompt` are mandatory. The live optional fields are `subagent_type`, `name`, `run_in_background`, `model` (`"sonnet"`, `"opus"`, `"haiku"`, `"fable"`), `effort` (`"low"`, `"medium"`, `"high"`, `"xhigh"`, `"max"`) and `isolation` (`"worktree"`, `"remote"`).

Suggested revision:

```typescript
const canDelegate = tools.includes("Task");

const fixture: AgentInput = {
  description: "Audit flaky tests",
  prompt: "Find the tests that fail intermittently and explain why.",
  model: "sonnet",
  effort: "high",
  isolation: "worktree",
};
```